**Q: Do the non-engineers at Anthropic really build anything with Claude? I'd like concrete cases.**

Anthropic has reported two, both from teams that it says don't write code. Its legal team worked with Claude to build a Slack-based legal review tool that automatically draws redlines, or suggested edits, from the team's own playbook. Anthropic says this brought marketing reviews from three days down to 24 hours, and that easy fixes are made before a lawyer reviews the draft.

The second case is finance. Anthropic's finance team turned a long business update document for executives into an interactive page, which the whole team now updates together with Claude.